The "What to Expect" template, used by the prospect-intake skill in Anthropic's Claude for Financial Advisors plugin, is organized under three numbered headings. A skill in this plugin is a workflow written as plain instructions for Claude Cowork. In order, the headings read:

```markdown
## 1. What We Received
## 2. What Happens Next
## 3. Who You'll Hear From, and When
```

They follow a title that names the prospect and a line giving the preparation date and the advisor.